**Q: My trimmer drops exactly N of the oldest thinking blocks, counted one by one. Oldest-first removal is permitted, so is there any catch?**

There is one: the cut must not land inside a group. With preserved thinking on the Claude API, where replayed `thinking` blocks are verified against the earlier conversation, thinking blocks that sit back to back in a turn, with no other block separating them, are checked together. You leave out the whole group or none of it. Suppose a turn opens with three consecutive thinking blocks followed by text, and your count ends after the first. Either extend the cut to all three or stop before that turn's group. Make the trimmer operate on such groups instead of on single blocks.